Picture a file's life in a Claude Managed Agents memory store, a public beta feature for text that persists across sessions. It starts with `memories.create` at the unused path `/preferences/formatting.md`, and the resulting snapshot is labeled `"created"`. Later `memories.update` rewrites the content, moves the path, or does both at once, and each such snapshot is labeled `"modified"`. Finally `memories.delete` removes the file, leaving a snapshot labeled `"deleted"`. These snapshots are memory versions, and the label lives in their `operation` field.